Devon administers employee accounts for a logistics company, and he decides who can use which tools inside Okta. As staff begin linking Claude to their work apps, he wants to make those decisions in the same place he makes all the others.

Enterprise-managed authorization for Claude fits that goal. It lets admins provision MCP connectors, the links between Claude and services such as Slack or Linear, through their organization's identity provider. An identity provider is the system that manages staff sign-in. According to Anthropic's Claude changelog, IT controls connector access "in the system it already runs, starting with Okta."

Okta is the first supported identity provider, so Devon's setup qualifies. He provisions the connectors through Okta, and people receive access automatically when they first log in. The feature is generally available on Team and Enterprise accounts.